# How to Trace Claude API Traffic to the Default Workspace

Suppose a service's usage turns up somewhere unexpected, and you suspect that its Claude API requests run in your Claude Platform organization's default workspace, the workspace that every organization has. These steps confirm or rule that out.

1. **Know the ID format.** Workspace IDs start with `wrkspc_`, as in `wrkspc_01JwQvzr7rXLA5AGx3HKfFUJ`. The default workspace has an ID of this form like any other workspace.

2. **Check the key's scope.** A Developer API key is scoped either to a single workspace or to the organization. A workspace-scoped key can access only that workspace's resources. If the key is scoped to the default workspace, its `scope` field holds the default workspace's ID.

3. **For an organization-scoped key, inspect the request.** Such a key relies on a workspace ID header, sent on each Claude API request, to choose the workspace. Look at the value that the service sends.

4. **Log the response header.** API responses carry the default workspace's ID in the `anthropic-workspace-id` response header. This Python helper compares a logged header value with the ID that you expect:

```python
def hit_default_workspace(headers, default_id):
    return headers.get("anthropic-workspace-id") == default_id
```

5. **Match the traffic to the right report.** The two reporting APIs label the default workspace differently:

| API | How the default workspace appears |
| --- | --- |
| Usage and Cost Analytics API | Under its `wrkspc_` ID |
| Legacy Usage and Cost API | `workspace_id` is `null` |

Searching a legacy report for the ID from step 4 will therefore miss the default workspace's usage. Look for `null` there.